A value such as `rbac_role_abc123` is a tagged ID, the format that identifies a role in the Claude API's compliance endpoints. When calling Get Compliance Role, that value belongs in the `role_id` position of the path, while the organization is identified by a UUID in the `org_uuid` position. With the organization UUID stored in a shell variable, the URL looks like this:

```
https://api.anthropic.com/v1/compliance/organizations/$ORG_UUID/roles/rbac_role_abc123
```